`response_requested`, `question` and `warning` are `kind.type` values on a Safety Notice, a message from Anthropic delivered through the Safety Cases API (beta, in the Compliance API). The first two call for answers through different channels. For `response_requested`, your team responds to the Safety Case. For `question`, your team contacts its Anthropic account team. A `warning` notice is a warning. Other kinds can be added by Anthropic, so accept ones you don't know.